A game studio runs a playtesting agent on its own build machines and wants it to carry bug notes from one run to the next. The process that picks up the agent's sessions was installed a while ago, and nobody has checked whether it can place those notes on disk.

In Claude Managed Agents (beta, Claude API), such notes live in a memory store, and on a self-hosted environment the worker process downloads the store and syncs changes back. That requires a worker that mounts memory stores. The qualifying options are:

- the `ant` CLI, version 1.33.0 or later
- `EnvironmentWorker` from the Python, TypeScript, or Go SDK

If the studio's `ant` CLI is older than 1.33.0, it should upgrade before attaching stores. If its tooling is written in another language, it can run the `ant` CLI worker or use `EnvironmentWorker` in one of those three SDKs.